Priya builds a support assistant for a bicycle shop. Customers keep asking about parts released in the last few months, and the assistant has nothing useful to say about them. Every Monday she looks up new product details herself and pastes them into the prompt.

The cause is that Claude answers from what it learned in training. It doesn't know about anything newer than that training, or anything that was never in it, so someone has to look those facts up.

The web search tool in the Messages API hands that legwork to Claude. Once the tool is in the request, Claude searches the web while it works on the customer's question and answers from what it finds. Priya should plan for two limits: each search is billed on top of tokens, and not every cloud platform offers web search.